The view-pdf skill in Anthropic's pdf-viewer plugin tells Claude to open its viewer when the user wants interactivity. Its examples include "Show me this contract", "Highlight the key terms and let me review", "Help me fill out this form", "Sign this on page 3" and "Stamp this CONFIDENTIAL". For pure ingestion, meaning requests that only need the text, it directs Claude to the native Read tool. The skill's reason is that the viewer's value is showing the document and collaborating on markup, not streaming text back.